Kwame holds an Admin API key with the `read:connectors` scope for his own business unit's Claude Enterprise organization. A peer in a sister unit asks him to check their integration demand too, so he passes their organization's ID and gets "not found".

That result follows the rules of the Get Connector Request endpoint, `GET /v1/organizations/connector_requests/{directory_connector_id}`. Reading a different organization through the `organization_id` query parameter is reserved for a `read:compliance_org_data` or `read:org_audit` key created for all of a parent organization's linked organizations, and it reaches children of that parent. Any other key, Kwame's included, may pass only its own organization's ID; another organization returns a 404.

A separate rule covers keys with no organization of their own: they must always pass `organization_id`. The endpoint is part of the beta Connectors API for Claude Enterprise organizations and needs `anthropic-beta: ce-connectors-2026-09-16`.